On her first week at a large insurer, an analyst tries to connect Claude Code to an internal tool server. Aiming it at the managed scope gives her:

```
Cannot add MCP server to scope: managed
```

Claude Code refuses to add an MCP server to that scope. She tries again without targeting it and receives a different refusal:

```
Cannot add MCP server: your organization's managed settings allow only MCP servers that plugins provide
```

This second message reflects her employer's configuration. An organization's managed settings can restrict Claude Code to MCP servers that come from plugins, and under that restriction adding a server directly fails. She stops retrying the command and asks her administrator whether a plugin provides the server that she needs.